# If-then guide: a session is gone but its storage isn't

Use these branches for self-hosted Claude Managed Agents on GKE when a session's `/workspace` volume (10 GiB by the chart's defaults) seems to linger. On other clusters, write `sandboxclaims` wherever `sandboxes` appears.

**If only the pod went away,** nothing is wrong. The volume is kept for the session's next message.

**If little time has passed,** wait. The dispatcher, which manages sandbox pods, usually needs about 5 minutes after an archive or a session-ending error, and up to 20 minutes after a deletion.

**If the dispatcher can't reach the server, or the server refuses its environment key,** fix that first, since it frees no volumes meanwhile.

**If the storage class uses `Retain`,** the disk and files outlast any deletion, even an uninstall.

**If the session was deleted without being archived,** search the log lines that the dispatcher writes every 5 minutes. The ID follows `session_id`.

```bash
kubectl -n cma logs deployment/cma-dispatcher --since=6m \
  | grep "could not check the claim's session" | grep "403 Forbidden"
```

**If the session isn't listed,** retry in 5 minutes, and then query directly. An empty result means that the volume is gone, and a listed sandbox means that cleanup continues.

```bash
kubectl -n cma get sandboxes -l anthropic.com/session-id=<session-id>
```

**If you have an ID,** forward the server's port, set `ANTHROPIC_API_KEY`, and ask for the session:

```bash
ant --base-url http://127.0.0.1:8400 beta:sessions retrieve --session-id <session-id>
```

**If a session prints,** stop, because it still exists. **If the answer is `404 Not Found` with `Session not found`,** delete the object that owns the volume. The files go too, unless the policy is `Retain`.

```bash
kubectl -n cma delete sandboxes -l anthropic.com/session-id=<session-id>
```